`service_tier` and `time_bucket_width` are the two settings used to segment Claude API usage and cost reports when sizing batch savings. Grouping by `service_tier` shows which traffic already batches. Choosing a finer `time_bucket_width` makes scheduled spikes visible. Both are needed because a profile grouped by model cannot separate traffic that could wait from traffic someone is waiting on. The data is completed by asking the application's owner which requests can wait.